**Q: What does the "Requires endpoint" badge in claude.ai want from me?**

It means your Claude Enterprise organization hasn't saved a URL for Inference hooks, the feature that sends checked items to your AI security server for an allow or deny verdict. Until one is saved, **Enforce verdicts** stays off with that badge, and the settings page warns that prompts aren't being inspected yet.

Click **Configure** to open the **Set up endpoint** dialog box. Its single field is **Endpoint URL**, the address that receives verdict requests, and it accepts only `https://` URLs. Click **Next** to save; the button on the page then reads **Edit**. Custom request headers and failure handling come later in setup, so you won't see them in this first dialog box.